# Four moments in the life of an overnight report job

Async tools on the Claude API let an application acknowledge a slow custom tool call with a *running result* (`"status": "running"`) and deliver the output afterward as a *late result*. They need a model that supports async tools and the wait tool (`wait_20261101`) in `tools`. Consider a finance assistant that compiles a quarterly report and a currency summary at the same time.

**The summary finishes first.** Claude receives it, describes it to the user and stops. The response carries `stop_reason` `end_turn` and contains no tool call. Reporting on one call while another runs is an ordinary reason for Claude to end a turn, and so is answering the user. The conversation has paused, but the work has not finished.

**The loop decides whether to exit.** A loop that quits on `end_turn` would never deliver the quarterly report. The question to ask is whether any async call is still running, and here one is.

**The application waits.** Claude did not call `wait`, so nothing needs an answer. The application sits until a running call has something to send. It bounds this period with a limit of its own, set longer than its slowest tool takes, and it ends the calls if that limit passes.

**The report arrives.** The application sends a `user` message holding the late result. That block can be the message's only content, unless Claude's turn-ending response was empty, which is handled differently. Claude may respond with new tool calls or end its turn once more, and the same exit check applies again. If Claude now calls a risky tool, such as a payment, the message that carried the report is not the user's approval of it.